A team that wants its code monitored for security vulnerabilities on an ongoing basis, with every finding followed until a fix is in place and with targeted patches proposed for human review, can get this inside Claude itself. The built-in capability that does the work is called Claude Security. Access has two conditions worth knowing: the feature is a beta, and it is offered to users on Enterprise plans.